Rafael, who buys ads for a coffee subscription, notices that a regenerated creator image looks "better" than the photo he started with. It is crisper, evenly lit, and the skin is flawless. He wonders why his creative lead rejected it.

The QuickDesign skill's avatar reference, in the quickdesign plugin of anthropics/claude-plugins-community, describes this tendency. According to it, `nano-banana-2` tends to "improve" an image when it regenerates one: it bumps perceived sharpness, adds professional studio lighting, smooths skin and removes phone-selfie tells. For UGC (user-generated content) ads, the reference says this kills the authenticity that makes the ad work.

Its remedy is to edit the supplied photo instead of regenerating it, leave out quality-upgrade words, and anchor the look with a line such as "Preserve the existing photographic quality and color cast of @Image1", where `@Image1` is the creator's photo.